**If I embed a resource's contents in an MCP prompt message, I can drop the URI since nobody needs to fetch it, correct? Also, is binary data allowed?**

Keep the URI, because it is mandatory. The Model Context Protocol (MCP) specification version 2026-07-28 requires an embedded resource (content type `resource`) to include three things: a valid resource URI, the appropriate MIME type, and either text content or base64-encoded blob data. Binary data is allowed, as blob data encoded in base64. This text example has all three required parts:

```json
{
  "type": "resource",
  "resource": {
    "uri": "resource://example",
    "mimeType": "text/plain",
    "text": "Resource content"
  }
}
```